**Writing unit tests for our refusal handler. For `fallback_has_prefill_claim` set to true, false, and absent, what should each case assert?**

True should continue, absent should continue, and only an explicit `false` should skip. The flag sits in a refusal's `stop_details` under fallback credit (Claude Platform beta, header `fallback-credit-2026-07-01`), and it governs the continuation, which is the retry that sends the partial response along with the credit token to another model. Some cloud platforms can leave the flag out, so its absence is no reason to drop that retry. The Python check, reached only when a token exists, is:

```python
details = response.stop_details
if details.fallback_has_prefill_claim is not False:
    ...  # queue the continuation retry
```

A plain truthiness test would fail your "absent" case, since it treats a missing flag like `false`.